A Claude Code cloud session is a session that runs in a cloud environment, working on a fresh clone of your repository. The machine it runs on is not your own computer. Claude Code in the terminal, the VS Code and JetBrains extensions, and the desktop app all read the same settings files on your machine, but a cloud session reads only some of those files. A setting that works in a local session therefore isn't guaranteed to apply in a cloud session.